Hana is treasurer of a housing co-operative and has ten minutes before a meeting to review a five-year financial plan. She wants to go straight to the figures that need her judgment or a fresh value.

If the plan was built under the `xlsx` skill, the spreadsheet instructions for Claude in the Excel demo of Anthropic's claude-agent-sdk-demos repository, she should look for cell fill. In the skill's color standards for financial models, a yellow background (RGB 255,255,0) marks key assumptions needing attention or cells that need to be updated. It is the only background color in that list; the blue, black, green and red conventions apply to text. The yellow rule is a default and holds unless the user or an existing template states otherwise, so Hana could ask for a different marker.